**Q: How do I decide which files to tick when adding a GitHub repository to a Claude project?**

Let the task decide. When you use Claude's GitHub integration to add repository content to a project (a workspace where several chats share the same background documents), the advice is to select files thoughtfully: include the files central to your task while staying within token limits. For a question about how request authentication works, for example, the files that implement authentication are the ones to select. Size also matters when you add several repositories, since the selected content has to fit within Claude's context window. If your first selection turns out to be wrong, select the repository in your project knowledge, change the chosen files and folders, and select **Update**.